A regional bank runs Claude Enterprise with separate organizations for retail, lending and IT. Its security engineer is building one monitoring dashboard and would rather not juggle a credential per business unit.

The Compliance API fits, and the choice that matters is how far the Compliance Access Key reaches. In a Claude Enterprise tenant, the parent organization centralizes identity, SSO and SCIM for the organizations beneath it. A key created for the parent can access every organization under it. A key created for a single organization sees that organization only.

For the bank-wide dashboard, the engineer needs a parent key. It is created through the Centralized Management procedure; a new key covers just one organization unless it is made at admin.claude.com. The regular claude.ai key-creation steps would suit a lending-only report. Access is fixed at creation, so decide first.